**Two domains in play: marketing site on `example.com`, OAuth callback on our auth provider's host. Which ones need the TXT record before publishing?**

Only the homepage's. To publish a Sign in with Claude OAuth app (a Beta Service) from the Claude Console, you prove control of the homepage's domain, so if your homepage is on `example.com`, that domain gets the DNS TXT record. A redirect URI, the address that the browser returns to after sign-in, can sit on a different domain, such as an authentication vendor's.

Register the vendor's URI before you publish. After the app is live, a new redirect URI that isn't local must be on a proven domain, while URIs that are already registered need no proof.